**How to download your Claude chat history and account data**

These steps apply to individual Claude accounts on Free, Pro, Max, or Ultra. The result is a data export, a copy of your conversation data and the user data for your account.

1. **Use the web app or Claude Desktop.** Claude for iOS and Claude for Android can't run an export.
2. **Open Settings > Privacy and click "Export data".**
3. **Wait for the email.** Generating the export can involve a small delay. When processing finishes, a download link goes to the email address associated with your Claude account.
4. **Sign in before you download.** The link requires you to be signed in to the account whose data you exported.
5. **Download the file right away.** The link expires 24 hours after it is created, and it may work only once.
6. **Unzip each file separately.** In a large export, the list of your artifacts may be split across several ZIP files. Give every ZIP its own folder, since the parts may overwrite each other when extracted into the same place.

**If you miss the 24-hour window:** go back to Settings > Privacy and click "Export data" again to get a new link. The exception is a link that was emailed to you because your personal account closed. That export can't be repeated, so the way forward is to contact Support soon.